Before any Qt5 libraries can be copied or linked for the Zoom Video SDK on Linux, the SDK has to be extracted and the shell moved into the resulting folder. Two commands do this, according to the Zoom plugin's Qt5 dependencies guide in the knowledge-work-plugins repository:

```bash
tar -xf zoom-video-sdk-linux_x86_64.tar.xz
cd zoom-video-sdk-linux_x86_64
```

The folder carries the archive's name without the `.tar.xz` extension, `zoom-video-sdk-linux_x86_64`.